A service desk supervisor wants evidence before closing a ticket about researchers locked out of Claude. Her colleague says that he aligned the addresses in Microsoft Entra ID and ran a full sync.

To verify a fix for the SSO/SCIM email mismatch, she takes a sample of provisioned people and confirms that each email in the provisioning log matches the format that single sign-on (SSO) sends, since Claude requires an exact string match. Then she asks an affected researcher to clear browser cookies for claude.ai and log in via SSO. The researcher should land directly in the organization's workspace.

If emails have updated but the person still can't log in, she looks for rogue free orgs or ghost accounts (seats provisioned with the wrong email), then has the person clear cookies and retry. This covers Claude Enterprise plans and Console organizations using SCIM provisioning, not Team plans.